**Base directory of a skill**

In an Agent Skills client, a skill's base directory is the parent directory of `location`, the absolute path to the skill's `SKILL.md` file. The client needs it later in the lifecycle for two jobs: resolving relative paths and enumerating bundled resources. It can be derived from `location` whenever it is needed. For a `location` of `/home/user/.agents/skills/pdf-processing/SKILL.md`, the base directory is `/home/user/.agents/skills/pdf-processing/`.